A civil engineering consultancy on Claude Enterprise already screens prompts on its own AI security server through inference hooks, which deliver each governed prompt before inference so the server can deny it. Now a developer there is building a review page that should show the complete site photos and scanned drawings that people uploaded to claude.ai, next to the organization's settings.

The Compliance API is the right source for that page. It returns richer data than inference hooks do, including organization settings and full non-text files. The trade-off is timing: it retrieves records after the fact and does not act inline, so it blocks nothing. The developer creates a Compliance Access Key with the relevant scopes, then calls the `/v1/compliance/*` endpoints on `https://api.anthropic.com`, sending the `x-api-key` and `anthropic-version` headers. Its content endpoints serve Claude Enterprise data only.